**`AsyncStreamResponse`: three ways to call `subscribe()`**

`com.anthropic.core.http.AsyncStreamResponse` comes back from `client.async().messages().createStreaming(params)` in the Anthropic Java SDK, and `subscribe()` is how you consume it. The method can be given a lambda that takes each chunk of the Claude response. It can be given an `AsyncStreamResponse.Handler`, which adds handling of errors and completion. It can also be given a chunk lambda together with an `Executor` on which that stream runs. The first and third forms look like this, with `params` as a `MessageCreateParams`:

```java
client.async().messages().createStreaming(params).subscribe(chunk -> {
    IO.println(chunk);
});

Executor executor = Executors.newFixedThreadPool(4);
client.async().messages().createStreaming(params).subscribe(
    chunk -> IO.println(chunk), executor
);
```